# Decision guide: working with saved memory in Claude (legacy memory, updated Settings layout)

A small number of Claude users still have the legacy memory experience. In the updated Settings layout, a setting called Generate memory from chat history marks an account as legacy. A setting called Generate memory from chats marks the new experience, which this guide doesn't cover. Choose the case that matches your goal.

**You want to see what Claude has saved.** Go to Settings > Your Claude and look for the control next to Claude's memory, labeled "Open" or "Manage." Selecting it shows your saved memory, apart from Claude Duet's working notes, which this view leaves out.

**You want Claude to remember a specific piece of information.** Start from the same place, Settings > Your Claude and then "Open" or "Manage," and add the information as an edit. This is the route to take when a memory import from another AI provider didn't retain a detail that matters to you.

**You would rather get your memory without opening Settings.** Ask for it in a conversation. The request to send Claude is: "Write out your memories of me verbatim, exactly as they appear in your memory."

**You want Claude Duet's working notes gone.** Those notes aren't among the saved memories shown in Settings, so you won't find them there. Deleting your Claude Duet data is what removes them.